Perplexity is a conversational answer engine founded in 2022. The startup integrates large language models (LLMs) with information on the internet so that users receive comprehensive, contextually relevant answers to their queries. Each response includes citations, which let a user check the factuality of the sourcing behind the answer. Anthropic's customer story about Perplexity describes the company's mission as changing the way people seek and discover information online using generative artificial intelligence.